Event planners complain that a venue-search agent sometimes takes ages to begin. The developer can't tell whether jobs are piling up or whether her machines have stopped asking for work, and she has been counting running containers by hand.

Claude Managed Agents offers a stats call for the work queue of a self-hosted environment. In Python:

```python
client = anthropic.Anthropic()
stats = client.beta.environments.work.stats(environment_id)
```

The REST form is `GET /v1/environments/{id}/work/stats`, and the CLI form is `ant beta:environments:work stats`. All three return `{type:"work_queue_stats", depth, pending, oldest_queued_at, workers_polling}`, which covers both the backlog and the polling workers.

Being a control-plane call, it authenticates with `x-api-key` instead of the environment key and uses the `managed-agents-2026-04-01` beta header. She should run it from outside the worker host, because an `ANTHROPIC_API_KEY` set on that host is an organization-scoped credential within reach of agent tool calls.